# Schema authorship and code execution in Claude API tools

Two questions classify any tool on the Claude API. The first asks where the code runs, and the second asks who wrote the schema, meaning the description of the operation and the shape of its inputs and outputs.

Answering the first question splits off server-executed tools, for which Anthropic runs the code. The remaining tools are client-executed: the response carries a `tool_use` block, the application performs the operation, and a `tool_result` block carries the output back. The second question then divides client-executed tools into user-defined tools, whose schema the developer writes, and Anthropic-schema tools, whose schema Anthropic publishes. That makes three categories.

User-defined tools dominate in practice, making up the vast majority of tool-use traffic. They reach logic that only one application has, for instance a query against its database, an HTTP call to its services or a write to its files. Schema, execution and results are all the developer's responsibility. The work resembles any typed interface, with a schema to define, a callback to handle and a result to return. The developer declares what is available, and Claude chooses from the conversation when and how to call it.

Authorship matters most for a handful of common operations: managing scratchpad memory, running shell commands, editing files, and controlling a desktop or a browser. A developer could write a custom tool for any of them, but the published `memory`, `bash`, `text_editor`, `computer` and `browser` schemas are trained-in. Claude has been optimized on thousands of successful trajectories that use those exact signatures. Compared with a custom tool doing the same job, it calls them more reliably and recovers from errors more gracefully.